# Cleanup checklist: what to capture before deleting a session transcript

Transcripts of Claude Managed Agents (beta) sessions don't go away when the agent finishes. A session is a stateful resource, and its transcript persists until you delete it. The feature is not eligible for zero data retention (ZDR), with self-hosted Managed Agents under Legacy ZDR as the only exception. Removing old transcripts is therefore a task for your team, and this list covers what to note first. The browser steps use the Claude Console session viewer, available to Developers and Admins.

- [ ] **Save the conversation.** The transcript groups it by model request, with thinking, tool calls (inputs and results), and message text. Filter the events if you want a subset, then copy or download them as JSON.
- [ ] **Check anything order-sensitive.** The Events tab of the Inspector side panel lists raw events in the order the server sent them, for the current thread. Select one to view its JSON.
- [ ] **List the deliverables.** The Resources tab names the files that the agent wrote to `/mnt/session/outputs`.
- [ ] **Note memory changes.** That tab also shows the memories in each mounted memory store and the changes this session made to them.
- [ ] **Write down the setup.** Record the container paths of mounted files, repositories, and memory stores, and the skills attached to the session's agents, all from Resources.
- [ ] **Store the totals.** Fetch the session once it is idle and keep its cumulative `usage` field (`Usage` in C# and Go), which holds token counts, server tool use, active time, and tracked list cost.